**How to add progress updates to a Python async tool loop**

With async tools on the Claude Messages API, a slow call is first answered with a `tool_result` that has `status: "running"`, and its final result follows later. A progress update is a result sent in between, carrying new output from work that hasn't finished. The reference Python loop from Anthropic doesn't send these. Adding them involves four of its names:

- `take_finished` waits for results and collects them.
- `add_results` puts results into `messages`.
- `add_response` stores Claude's response.
- `last_results` is the dictionary below.

```python
last_results: dict[str, ToolResultBlockParam] = {}  # by tool_use id: the results in the last message while no response from Claude follows it
```

**Step 1: collect new output.** As written, `take_finished` deals only with calls that complete. Extend it so that it also gathers fresh output from calls that are still in progress.

**Step 2: update `add_results`.** It must distinguish a call's first running result from a later update. The `status` field is no help, since both say `"running"`, so the function needs some other way to tell which is which.

**Step 3: handle skipped updates.** When the loop decides to skip an update, it holds on to that update's output and sends no request.

**Step 4: make the skip decision at the right moment.** Decide only once `add_response` has run. The reason is the hold, the period when the loop leaves Claude's `wait` call unanswered until a running call finishes or the time limit passes. The loop stores a response only when each of its calls has a result, so during a hold the response isn't in `messages` yet. At that point `last_results` still has the results that came before the response, and a check against it would read outdated state.